The capability table for Claude Mythos 5 lists its modalities as "Text and images → text": a request can contain text and images, and the reply is text. Two size limits go with that. The context window is 1M tokens, and max output is 128K tokens, a figure that describes the synchronous Messages API. These capabilities are open only to organizations verified through Anthropic's verification programs.